**My code lives on a plain rented server with no identity provider. It isn't my laptop and it isn't CI. Am I stuck?**

You still have options. The Claude API matches authentication to where code runs: `ant auth login` for your own computer, and Workload Identity Federation for CI or a server with an identity provider. Everything outside those two cases uses other methods. A Developer API key is one of them, and App Attest is another, intended for iOS or macOS apps. For a server like yours, the Developer API key is the one to look at.

Organization management is handled separately. If the same server will later manage your organization through the Admin API or the Compliance API, that work uses Admin API keys and tokens.